Whichever supported model handles a request, a summary written without a custom prompt is requested in the same outer form: enclosed in `<summary></summary>` tags and holding what a later context window needs in order to carry on with the task. The exact text that asks for it varies from model to model, so no one prompt describes them all. These model-specific texts are the default summarization prompts of threshold compaction, the automatic summarization feature that the Claude Messages API offers in beta through the `compact_20260112` edit and the `compact-2026-01-12` header.